**I already named my vault. Does the credential just inherit that label, or can it have its own? Claude Managed Agents, Anthropic Ruby gem.**

It can have its own. Both beta create calls accept a `display_name:` keyword, one for the vault (the credential store) and one for each credential you put inside it.

```ruby
vault = client.beta.vaults.create(
  display_name: "Alice",
  metadata: {external_user_id: "usr_abc123"}
)

credential = client.beta.vaults.credentials.create(
  vault.id,
  display_name: "Alice's Slack",
  auth: auth
)
```

Above, `auth` stands for the credential's auth hash. The vault is labeled `"Alice"` after the user it belongs to, while the credential is labeled `"Alice's Slack"` after the user and the service. On the credential call, `display_name:` is a keyword beside `auth:`, not a key within the `auth` hash.